When a call is missing from a trace, check whether the call has an event at all. In Claude Managed Agents (beta, `managed-agents-2026-04-01`), sessions that use async tools can include calls with no event, and such calls don't show up as spans. For these eventless calls, the gap in the trace is the defined behavior of OpenTelemetry spans with async tools.